**How to Pull Payroll Inputs from Gusto with payroll-prep**

The payroll-prep skill in Anthropic's Small Business plugin gives Claude these instructions for a business whose payroll lives in Gusto.

1. **Check blockers first.** Call `list_payroll_blockers` before pulling anything else and restate any blockers in plain English. They decide whether the run stages in Gusto or ships as a run sheet.
2. **Test that data is arriving.** Pull `list_employees` and `list_pay_schedules`. If either comes back empty for a company that reports a headcount, or if the blockers call errors, stop the Gusto path, say so, and use the run sheet path.
3. **Read hours.** Call `list_time_records` with the period start and end, and look at its `source` field first. `native` gives shifts with clock-in, clock-out and breaks. `third_party` gives timesheets, and `get_time_sheet` on a timesheet's top-level id returns per-day lines. `none` means Gusto holds no hours, so switch to the spreadsheet path.
4. **Read leave taken.** Call `list_time_off_requests` for the period with `status: approved`. Pay each approved day as paid time off (PTO) or sick, not as worked. Flag pending requests. The tool withholds notes, so do not ask for them.
5. **Read balances.** `get_time_off_balances` returns available, accrued, used and pending time per policy and feeds the over-balance check. Policy names require the time-off-policies scope; without it, match on policy uuid.
6. **Read roster and history.** Take roster, rates and classifications from `list_employees` and its compensations. Take the last processed run's per-person totals from `list_payrolls` and `get_payroll`.

When the owner fills in a missing punch, write it with `record_time`. Use only times the owner stated, and show them to the owner before writing.